A utility company runs its outage report summarizer on Claude Platform on AWS. The developer tries to sign in directly to Anthropic's application site and finds no way in.

On Claude Platform on AWS and on Claude Models on Google Cloud (Anthropic managed), the Verification Portal accepts sign-ins only from the Console. To apply for Enterprise Frontier Safeguards (EFS, in beta), she follows this path:

1. On the Console's Grants or Programs page (https://platform.claude.com/settings/grants), click **Open Verification Portal**.
2. Sign in and click **Apply** on the **Enterprise Frontier Safeguards** card.
3. Click **Start application** and follow the prompts.

Anthropic emails the decision, but on these two platforms the email might not reach her. She should check the portal as well instead of relying on her inbox.